The **Foundry credentials** card in Claude Desktop on 3P's in-app configuration window shows different fields for each authentication approach. With an API key, it takes the Azure AI Foundry resource name and the Azure AI Foundry API key, and the Entra ID fields are hidden. With in-app Entra ID sign-in, it takes the resource name, Entra ID tenant ID, Entra ID client ID and Entra ID sign-in flow, and the API key field is hidden. The flow is `browser`, `broker`, or empty for the default device-code flow. The Azure AI Foundry base URL, for routing requests through a gateway, is optional in both cases.